`AskUserQuestion`, the tool Claude uses in the Claude Agent SDK to ask clarifying questions, has fixed size limits per call. One call supports 1-4 questions, and each of those questions has 2-4 options. An application that displays the questions therefore handles at most four at a time from a single call, with no more than four of Claude's options under each.